The recruiting team at a manufacturer plans to use AI to screen applicants, with a person reviewing the results. The company's AI policy says "we do not use AI in employment decisions." The lawyer advising HR sees that the plan and the policy cannot both stand as written.

The policy-monitor skill in the `ai-governance-legal` plugin (anthropics/claude-for-legal) handles this under "What conflicts" in direct query mode, which checks a proposed practice against the AI policy. For each conflict, the output quotes what the current policy says, states what the proposed practice does, and gives a resolution. The skill tells Claude to say which one needs to change. Usually the practice adjusts to match the policy, or the policy is updated to a defensible new position. The instruction is to "never silently accept both". The lawyer reviews and approves any change to the policy.